**Beta headers for dated tool types defined inline**

Dated tool types keep their own beta header requirements when defined by value, that is, sent as a full definition in a `tool_addition` block of a mid-conversation system message. The `inline-tools-2026-09-15` header enables the inline definition on the Claude Messages API, for models supporting mid-conversation system messages, but it doesn't stand in for a tool's own header. If the server tool you define requires one, send that header on every later request in the conversation.